On-demand API retrieval is the default design for a Compliance API integration: the integration requests data when it needs it and maintains no parallel copy. An archive of your own is warranted only for data that must outlast its retention period or its deletion. Timing matters in those cases. Content that retention has removed, or that has been deleted, can't be returned by the Compliance API, so the export must be finished before either event.